Changing target, in `/claude-api hillclimb`, is the offer to make when a remaining eval failure matches none of the five root-cause buckets: artifact gap, grader disagreement, harness / infra, structural and variance. The lack of a match is information in itself. It suggests that the artifact being tuned in the Claude-powered app may not be the bottleneck for that slice of cases. Forcing the failure into the closest-looking bucket is the thing to avoid.